Hannah, a freelance front-end developer, runs Prettier by hand after each Claude Code session because her written reminder to format is sometimes skipped.

A `PostToolUse` hook, which Claude Code runs after a tool call, takes over that job. She puts this in `.claude/settings.json`:

```json
{
  "hooks": {
    "PostToolUse": [
      {
        "matcher": "Edit|Write",
        "hooks": [
          { "type": "command", "command": "f=$(jq -r '.tool_input.file_path') && npx prettier --write --ignore-unknown \"$f\"" }
        ]
      }
    ]
  }
}
```

Claude Code now runs Prettier on the affected file after every `Edit` or `Write` call. To check it, Hannah asks Claude to use the `Edit` tool to add a badly indented line to a file that Prettier formats, and the saved file comes back with the indentation fixed. A hook fires only on the tools in its `matcher` field, so this one doesn't run when Claude edits a file with the `Bash` tool.